Uploading, listing and fetching documents correspond to the tools `bigdata_upload_document`, `bigdata_list_documents` and `bigdata_fetch_document` in a Claude marketplace entry for financial research. Tags and connectors have the listing tools `bigdata_list_tags` and `bigdata_list_connectors`, and two further tools are `bigdata_help` and `bigdata_mcp_instructions`. The entry that offers these seven tools is Bigdata.com.